To hold on to a personal copy of Claude conversations, including ones that ran on Claude Sonnet 4.6, a user can export their Claude data, an option available at any time. The December 8, 2026 removal of Sonnet 4.6 from the model selector on Free, Pro, Max, and Ultra plans deleted nothing, so the originals stay in the account alongside any exported copy.